An IT administrator has an automatic check that calls a tool on an internal MCP server, and that server restarts often. After updating Claude Code, he sees the same check logged twice, and he also wants work to stop when the check can't be reached.

Claude Code 2.1.354 explains the duplicates. It changed `mcp_tool` hooks to retry instead of blocking when their server restarts or its connection keeps dropping, so they may run twice. To block if the retry fails, he sets:

```json
"onFailure": "block"
```

The same version changed managed `PostToolUse` hooks too. When such a hook rewrites the output of a failed tool call, the call stays an error, so the hook can't turn a failure into a success.